The Claude for Nonprofits skills are already in nonprofit staff members' accounts, according to Anthropic's page for the webinar "Claude for Nonprofits: A Staff Guide to Making Claude Useful on Day One". The page says these skills take a piece that is due from plan to a checked draft written in the organization's voice. A GivingTuesday appeal is the example worked through in the session, and the same pattern is said to apply to a grant report or a board update.